The user-filtered form of List chats in the Compliance API (Claude Enterprise) takes 1–10 `user_ids[]` values, obtained from List organization users. It suits cases such as a legal hold on named custodians, the users whose chats are held. Sorting is always by `created_at`, and `order_by=updated_at` returns a 400 error. `after_id`, `before_id` and `project_ids[]` are all supported. In cURL:

```bash
curl --fail-with-body -sS -G \
  "https://api.anthropic.com/v1/compliance/apps/chats" \
  -H "x-api-key: $ANTHROPIC_COMPLIANCE_ACCESS_KEY" \
  -H "anthropic-version: 2026-10-21" \
  --data-urlencode "user_ids[]=user_01WxYzAbCdEfGhJkMnPqRsTu" \
  --data-urlencode "created_at.gte=2025-06-01T00:00:00Z" \
  --data-urlencode "limit=100"
```